**From a Python script's output to an agent definition**

You have `gen.py`, which prints JSON or YAML describing an agent, and you want that text sent to the Claude API. Piping it directly is unreliable, since Anthropic's `ant` CLI waits no more than 10 ms for stdin. Finish the script first and continue only on success:

```sh
body=$(python3 gen.py) && ant beta:agents create <<<"$body"
```

This is capture-then-send; `beta:agents` is a beta resource and `<<<` needs bash or zsh. Bodies with a secret in a required field use `printf '%s' "$body" | ant ...` instead, because here-strings can be written to a temp file.